Discarding a response and resending the request with different settings takes one call in the beta tool runner of the Claude API's Java SDK. By default, that runner adds the assistant message and tool results to its history after a tool-call turn. Replacing the parameters from within the loop body turns the addition off for the turn: the message that was just yielded is thrown away, and the next iteration sends exactly what you supplied. The method is `runner.setNextParams()`, and `runner.params()` gives the current values to start from.

```java
runner.setNextParams(runner.params().toBuilder().maxTokens(4096).build());
```